**Claude for commerce reference implementation**

The Claude for commerce reference implementation is a complete project that developers can fork, meaning they copy it as the base of their own work. It is the starting point for building a shopping agent or a merchant agent with the Python version of the Claude Agent SDK. Both kinds of commerce agent begin from this same reference implementation.